**OpenTelemetry tracing for the Claude API is not a usage ledger**

OpenTelemetry tracing for the Claude API records requests as spans, the individual steps of a trace, but those spans are not a complete account of usage. Their delivery is best effort, and a caller that turns off the sampled flag in its `traceparent` header leaves that request's spans out. The Usage and Cost Analytics API also counts requests that have no spans, typically within 4 hours. Grouping its results by `api_key_id` shows the usage of each Developer API key, which can help spot a leaked key.